Two teams at one company each run a sync job against the Claude Enterprise Analytics API with their own key. One pulls connector usage at 40 requests per minute, and the other pulls cost reports at 30. Together they send 70, which is over the default of 60 requests per minute. The two jobs share that budget because the API's rate limit is set at the organization level, covers every endpoint in the API, and is not granted per key. If 60 is too few, the Anthropic account team is the contact for discussing a change.